**Q: I'm writing a long set of directions for Claude in our Slack workspace through Terraform. I assume blank lines at the start and end don't count against the length cap. Correct?**

Correct. On the `anthropic_beta_claude_tag_slack_workspace` resource in the Anthropic Terraform provider, `settings.instructions` is a string of instructions for Claude, and its limit is 8,192 characters, counted after leading and trailing white space is trimmed.

```terraform
settings = {
  enabled      = true
  instructions = "Keep replies short."
}
```

A value made up only of white space does not get stored as instructions. Blank text clears the instructions, and null does the same. Leaving `instructions` out of `settings` also makes Terraform clear the stored text, and the old value cannot be restored.